**Range limits for `time_bucket_width="1m"`**

`time_bucket_width="1m"` asks the Claude API's beta Get Cost By Dimension endpoint for one-minute buckets, and it shortens the range a request may cover. The span from `starting_at` to `ending_at` can be at most 24 hours. It drops to 6 hours when `group_by[]` contains `claude_project_id` (the claude.ai Project dimension) or a tag. As with any bucket width, `ending_at` is required. The endpoint isn't available to organizations with HIPAA readiness enabled.

```http
GET /v1/organizations/analytics/cost?starting_at=2026-09-01T00:00:00Z&ending_at=2026-09-02T00:00:00Z&time_bucket_width=1m
anthropic-beta: analytics-usage-cost-2026-08-24
```